**Keeping a tool switched off across updates**

An entry that disables a tool lasts only while your updates to the agent's tools keep including it. Leave it out and it is dropped, after which the toolset's settings decide how the tool behaves and whether it is enabled. The cause, in Claude Managed Agents (beta) on Amazon Bedrock, is replacement: an update swaps out the agent's `tools` field (`Tools` in C# and Go), `configs` entries included. Send back all the content you intend to retain.